# Reading a Sign in with Claude authorization URL, parameter by parameter

A user clicks the Claude sign-in button, and the back end replies with a 302 to `https://auth.claude.com/oauth/authorize`. At that authorization endpoint the user signs in to Claude and approves the app. Here is such a URL, split across lines, with placeholders for the generated values:

```text
https://auth.claude.com/oauth/authorize
  ?response_type=code
  &client_id=clid_01ABcDeFgHiJkLmNoPqRsTuV
  &redirect_uri=https%3A%2F%2Fapp.example.com%2Fclaude%2Fcallback
  &scope=openid+email
  &state=RANDOM_STATE
  &nonce=RANDOM_NONCE
  &code_challenge=CODE_CHALLENGE
  &code_challenge_method=S256
```

| Parameter | What goes in it |
|---|---|
| `response_type` | The value `code` |
| `client_id` | The ID you copy from platform.claude.com after registering the sign-in app |
| `redirect_uri` | The address to which the browser returns with the result |
| `scope` | The requested scopes, here `openid email` |
| `state` | A new random value, checked on the callback |
| `nonce` | A new random value, checked when the ID token is validated |
| `code_challenge` | The `S256` hash of the code verifier |
| `code_challenge_method` | The value `S256` |

The last two rows implement Proof Key for Code Exchange (PKCE), which Sign in with Claude requires with the `S256` method. The back end generates a random code verifier, puts only its hash in this URL, and holds the verifier until it exchanges the returned code for an ID token. A URL that contains the verifier itself is built incorrectly.

Because `client_id` comes from registration, the app must be set up before a working URL can be built. Signing in with Claude is a Beta Service, so this endpoint and its parameters can change during the beta.